**On Docker Compose we always ignored `connection from a non-loopback address`. We've moved our Claude Enterprise MCP tunnel to Helm and the proxy logs it again. Still noise?**

Not on Helm. There, the warning says that something other than the pod's own tunnel client connected to the proxy. Verify two things: `networkPolicy.ingress.enabled` is `true`, and your cluster's network plugin enforces NetworkPolicy. If you edit the value, apply the change.

Docker Compose behaves differently, which explains your old habit. The warning appears there for each request, and it's expected when `peer_addr` is the address of the `tunnel-client` container.